Questions about Box content can be aimed at one file, at multiple files or at a hub, and a separate tool is named for each scope: `ai_qa_single_file`, `ai_qa_multi_file` and `ai_qa_hub`. Extraction comes in freeform and structured variants, through `ai_extract_freeform` and `ai_extract_structured`. Claude gets these five AI tools from the Box connector, with availability managed by administrators.